**The agent runtime and the evaluation harness**

Two components in Anthropic's article "Don't let infrastructure slow down your agent build" (Alexander Bricken, December 14, 2026) make evals repeatable at scale: a runtime that executes the agent and a harness that tests it.

An agent's first version usually runs on an engineer's laptop, which the article considers adequate for a demo. The arithmetic soon outgrows it, since 100 test cases with five trials each already come to 500 runs. With no shared runtime, a few hundred runs in sequence take too long, state is hard to maintain between errors, and no one else can reproduce the result. A score also carries less meaning when the tested environment differs from the deployed one.

A runtime addresses this by letting the team pin the agent's harness, package it in a container and set a network policy with resource limits. Both the evaluation agent and the production agent should run there. Most enterprises route the runtime's outbound traffic through an egress proxy, which has to allow each host the agent calls. Claude Managed Agents is named as one option for teams that prefer not to build this themselves.

The evaluation harness sits on top. It loads each test case, starts a trial on the runtime, runs the graders once the agent finishes, and writes results to the observability platform that stores transcripts, and all of this should take one command. The agent's changes during an eval go to a log rather than real systems, and graders inspect that log. Evals run by hand fail at scale and stop being comparable.

Anthropic recommends building the evaluation harness on synthetic data while the rest of the stack is under way, then reusing it after launch as a regression test for any change to the model, prompt or a tool.